The domain sdk.modelcontextprotocol.io carries the documentation sites of the official Model Context Protocol (MCP) SDKs, with one subdomain per language. TypeScript uses `ts` and Python uses `py`, while the others use the language name. Swift is the exception: the 2026-07-28 MCP documentation lists it only with its GitHub repository, modelcontextprotocol/swift-sdk.

```
https://ts.sdk.modelcontextprotocol.io
https://py.sdk.modelcontextprotocol.io
https://csharp.sdk.modelcontextprotocol.io
https://go.sdk.modelcontextprotocol.io
https://rust.sdk.modelcontextprotocol.io
https://ruby.sdk.modelcontextprotocol.io
https://java.sdk.modelcontextprotocol.io
https://php.sdk.modelcontextprotocol.io
https://kotlin.sdk.modelcontextprotocol.io
```